With the encrypt-and-decrypt rule for his company's key already written, a developer at a surf-lesson marketplace assumes the policy is finished. The sample policy for customer-managed encryption keys (CMEK) on Claude Platform on AWS has two more statements:

```json
{
  "Sid": "AccountRootAdmin",
  "Effect": "Allow",
  "Principal": {
    "AWS": "arn:aws:iam::<AWS_ACCOUNT_ID>:root"
  },
  "Action": "kms:*",
  "Resource": "*"
},
{
  "Sid": "AllowClaudePlatformOnAWSDescribe",
  "Effect": "Allow",
  "Principal": {
    "Service": "aws-external-anthropic.amazonaws.com"
  },
  "Action": "kms:DescribeKey",
  "Resource": "*",
  "Condition": {
    "ArnLike": {
      "aws:SourceArn": "arn:aws:aws-external-anthropic:*:<AWS_ACCOUNT_ID>:workspace/*"
    }
  }
}
```

`AccountRootAdmin` gives the account root `kms:*`, meaning every KMS action on the key. `AllowClaudePlatformOnAWSDescribe` gives the service principal `kms:DescribeKey` separately from the cryptographic actions, and its sole condition is `ArnLike` on `aws:SourceArn`, with no compartment ID check. In both statements, as everywhere in the policy, he replaces `<AWS_ACCOUNT_ID>` with the ID of the AWS account that hosts his organization.